**Q: First time setting up Claude Code with a self-hosted Agent Proxy. What counts as a "runner", and which secret does it have?**

A runner is a pod, VM, or container that does three things: it registers with Anthropic, takes a session, and checks out that session's repository. The session is the Claude Code process that does the work.

Each runner has the secret it starts with, which is one of two kinds:

- The environment secret, the credential that registers runners.
- For an on-demand runner, the single-use secret that its `spawn-runner` hook receives.

The Agent Proxy sees this starting secret, and it goes to Anthropic in token redemption when the runner registers.